Banny Attiey, Measurement Advisor at the International Rescue Committee (IRC), serves as the local measurement focal point in Burkina Faso. As health facility teams request changes, Attiey updates the IRC's Claude-built dashboard in natural language. According to Attiey, the team was able to steer the data presentation in the desired direction without needing any special expertise, which Attiey called "a step forward in real-time support for decision making."